Nadia maintains a nightly job for a museum that sends catalogue scans to the Claude API. One morning the log shows that new uploads are failing with HTTP status 400, although the scans look the same as always.

The log entry includes `error_code: "storage_quota_exceeded"`. In the Claude Files API, this code means the organization's file storage quota is exhausted. The limit belongs to the whole organization. The documented fix has two steps: delete files to free up space, then retry the upload.

```
DELETE /v1/files/{file_id}   # remove files no longer needed
POST   /v1/files             # retry the upload
```

To choose what to remove, Nadia can list stored files with a GET request to `/v1/files`. Once space is free, she reruns the failed uploads.